**Retrying a refused request that used `output_format` or forced tool use**

Requests to Claude's beta Messages API that use `output_format` or a tool-forcing `tool_choice` can't redeem a `fallback_credit_token` by appending the partial `assistant` turn, and neither can refusals lacking continuable partial content. The retry is the untouched original body plus the token, which the refusal indicates with `fallback_has_prefill_claim: false`. If server tools, MCP connector tools included, had already run before an `output_format` or forced-`tool_choice` request was refused, the token may be unusable. A 400 demanding continuation of the partial response then means dropping the token and retrying without it.